The algorithmic-art skill in Anthropic's anthropics/skills repository states its rule for the core algorithm in one line: "The algorithm flows from the philosophy, not from a menu of options." The philosophy is the aesthetic manifesto that Claude writes first, and the skill says it should dictate what gets built. Claude is told to avoid thinking "which pattern should I use?" and to think instead "how to express this philosophy through code?"